**`processQuery` in the TypeScript MCP client**

`processQuery` is the method at the center of the TypeScript version of the "Build an MCP client" tutorial in the Model Context Protocol (MCP) docs, version 2026-07-28. It sends the stored conversation to Claude through the Anthropic Messages API and keeps looping for as long as Claude requests tools, up to a turn limit. Once a round of tools has run, the method records that round in two steps: first Claude's assistant message, then one user message that carries the results.

```typescript
this.messages.push({ role: "assistant", content: response.content });
this.messages.push({ role: "user", content: toolResults });
```